A platform engineer at a furniture retailer has a build job that packages a new returns-handling helper for Claude. He wants the job to publish it for the company, and he is sketching three steps: register the helper, upload a build, then mark that build as live.

In the Plugins API, which only Claude Enterprise organizations can use, a single request covers all three. `POST /v1/organizations/plugins` creates a plugin owned by the organization along with its first version. That first version becomes the served version, meaning the one that members receive, so no follow-up call is needed to select it.

The response is the plugin object itself, including its `id` and `served_version_id`, which the job can log. Because this is a write, the Enterprise Admin API key in the pipeline needs the `write:plugins` scope.